A contractor is estimating three versions of a remote-inspection client for Windows and has to price the work of drawing video on screen. His question is who paints the frames in each version: his code or Zoom's library.

The Zoom plugin's UI Integration Guide for Zoom Video SDK Windows answers by UI framework:

| Framework | Rendering route |
|---|---|
| Win32 | Canvas API (the SDK renders) |
| WinForms | Raw Data Pipe (the app renders) |
| WPF | Raw Data Pipe plus BitmapSource |

With the Canvas API, a Win32 app hands the SDK a window handle (HWND) and the SDK draws into it. With the Raw Data Pipe, frames arrive as `YUVRawDataI420` data, and the WinForms pattern converts them from YUV to a bitmap for the app to display. WPF uses the same pipe and adds BitmapSource conversion. His estimate should include rendering code for both C# versions.